`get_velocity` is the method of a trained veloVI model that returns RNA velocity, and it also supplies uncertainty estimates, according to the veloVI reference in the scvi-tools skill of Anthropic's bio-research plugin. veloVI is a deep learning approach to RNA velocity. With `vae` as the trained `scvi.model.VELOVI` model, the reference passes `n_samples=100`, `return_mean=True` and `return_numpy=True`, and unpacks two results, `velocity_mean` and `velocity_std`.

```python
velocity_mean, velocity_std = vae.get_velocity(
    n_samples=100,
    return_mean=True,
    return_numpy=True
)
```